Statuses 301, 302, 307, and 308 in a `request completed` line of the Claude Enterprise MCP tunnel proxy log are redirects sent by the MCP server, which the proxy returns unchanged. The remedy is to edit the connector URL so that it contains the final path. Include a trailing slash if the final path has one.